Surely a test call is harmless enough for an ordinary key? A developer at a travel-itinerary app assumed so while moving the company's monitoring feed to a new endpoint.

For a Claude Console organization, the Admin API lists all of these OpenTelemetry destination requests as sensitive actions, testing included (paths follow `/v1/organizations`):

```
POST        /telemetry_destinations
POST|DELETE /telemetry_destinations/{destination_id}
POST|DELETE /telemetry_destinations/{destination_id}/workspaces/{workspace_id}
POST        /telemetry_destinations/{destination_id}/test
```

The first line adds a destination, the second changes or deletes one, the third adds or removes a workspace on it, and the fourth tests it. They affect how the organization is monitored, so they are sent with a short-lived access token that has the `org:admin` scope. Even where an admin allows API keys to perform sensitive actions, a Console Admin API key still cannot add, change or delete a destination, or change which workspaces it covers.